An external OIDC identity is bound to Anthropic by an authorization rule, and the Claude API can return that rule as JSON. A successful call to `GET /v1/organizations/federation_rules/{federation_rule_id}`, made with an `org:admin` OAuth access token and not an Admin API key, responds with it. The example response marks the object with `"type": "federation_rule"`. The return type of this beta endpoint, Get Federation Rule, is called `BetaFederationRule`.